Priya, a data engineer, leaves several Claude Code jobs working unattended while she sits in meetings. She remembers that after Claude Code updated itself, opening one of those jobs meant waiting while it started up again from scratch, so she used to open each one early just to get the wait over with.

Those jobs are background agent sessions, and the delay was a cold restart. Claude Code 2.1.163 (June 4, 2026) changed how they handle a new release: background agent sessions began updating to the new Claude Code version in the background. As a result, opening a session after an update no longer waits on a cold restart.

Priya can run `claude --version` to confirm that she has 2.1.163 or later, and then drop her warm-up routine.